**Q: I've been doing agentic coding for a while, and even my careful plans get broken by edge cases. Am I right that planning can't catch everything?**

A: Anthropic's Thariq Shihipar agrees. In his July 6, 2026 field guide to Claude Fable 5, he argues that however much planning is done, unknown unknowns (things you haven't considered at all) are always lurking. Partway through the work, the agent may find an edge case in the code that calls for a different tack. His response is to ask Claude Code to keep a temporary file named `implementation-notes.md`, or an `.html` equivalent, recording the decisions it makes. He and Claude can then learn from that record for their next attempt.